Clay's habit of repeated rebuilding was described by Kareem of Clay in "The Claude Code guide for startups" (August 20, 2026). "What we do at Clay is you build it and then you build it again and then you build it again," he said. By the fourth build, in his account, the team knows everything that is needed and gets it right. He said Clay does not necessarily throw things away, but rebuilds them with more clarity.